A nurse holds a waitlisted Indian Railways ticket and cannot keep checking her phone during a long shift. With the RailCore connector in Claude, she can check her PNR and then have it tracked. Tracking brings alerts when the waitlist moves or when the chart is prepared.

Her brother, who will meet her on arrival, needs something different. RailCore can also watch a train so that the user knows when it reaches a station. Train watches and saved trips belong to the RailCore account used at sign-in. Live positions can lag by a few minutes, and each RailCore answer states when it was last updated. The connector's tool list includes `check_pnr_status`, `track_pnr`, `stop_tracking_pnr` and `stop_watching_train`.